An export taken from a project's session list may not hold everything that deletion destroys. In claude.ai's new projects experience, the Compliance API's list can leave out some older sessions, yet Delete project can still remove them. Sessions are also only part of the preparation. A Claude Enterprise organization exports whatever it must keep from the project's attachments and from the chats of the project's owner as well. The owner's chats come from List chats, with the owner's ID as `user_ids[]` and no `project_ids[]` filter.